Looking for a single piece of Claude Managed Agents that is HIPAA eligible turns up nothing, because the "Not eligible" status extends to all sub-features of this beta. A developer who saves a model, a system prompt and tools under one ID, then references that ID when starting sessions, is using one of those sub-features. That resource is the agent configuration, and it is not eligible for HIPAA either.